A consultancy generates monthly PDF reports on a client's security settings. The report template marks a sign-off as lapsed whenever its state field is empty, and valid sign-offs are being printed in red.

In the Claude Compliance API's security posture results (`GET /v1/compliance/organizations/{organization_id}/security_posture`), a sign-off is an `attestation` object, and its `state` says whether it is in effect. Two values mean that it is: `in_force` and `null`. A `null` state means the same as `in_force` and appears only on manual controls. An unknown `state` should be read as not in effect, so an allow-list is the right test in Python:

```python
def in_effect(attestation):
    return attestation["state"] in ("in_force", None)
```

The function expects an attestation object. A `null` `state` inside that object differs from a control whose entire `attestation` field is `null`, which the template must handle before calling it.